Stripping `thinking` blocks on a model switch is a harness bug under preserved thinking on the Claude API, and so is rebuilding the history from what each model was shown. Either one edits earlier content and causes a prefix break. The diff shows the blocks as removed, with the pattern `predecessor_missing` if they came out of the middle. The removed reasoning is gone for good when the conversation returns to the model that wrote it. Stop stripping: the API already leaves out whatever the current model cannot read.